A graduate student named Amara is writing a Python script that asks Claude about the latest quantum computing developments. She knows Claude can look things up online through the Claude API, but she is unsure what to write in her code to allow it.

She needs the schema for Claude's built-in web search tool, a small object with three required fields: `type`, `name` and `max_uses`.

```python
web_search_schema = {
    "type": "web_search_20250305",
    "name": "web_search",
    "max_uses": 5
}
```

The `type` value is `web_search_20250305`, the `name` is `web_search`, and `max_uses` caps how many searches Claude can perform, five in this example. Amara includes the object in the `tools` array of her API call. Her organization has to enable the Web Search tool first, at https://platform.claude.com/settings/capabilities.